A general counsel has just read a review of his company's withheld documents: some flagged entries, a few recommended removals, and a note about vague descriptions. He wants to know what he could do now, without the software choosing for him.

The privilege-log-review skill in the claude-for-legal litigation-legal plugin tells Claude to end with a next-steps decision tree, a set of options defined in the `## Outputs` section of CLAUDE.md. Claude is to customize those options to what the skill just produced, so in his case they would be fitted to the flags, recommended removals and description problems in this particular review. The skill puts the division of labor in one sentence: "The tree is the output; the lawyer picks." He reads the options and chooses the next step himself.